**Is the slide-making feature in Claude's desktop app out for third-party deployments yet, or is it still limited?**

It is out. Anthropic's changelog announced that Design and Slides are now generally available in Claude Desktop on third-party (3P). Design and Slides are the two features for making designs and slide decks with Claude, and the announcement covers both of them. General availability does not mean that they are already switched on for everyone, though: an admin still has to enable them for the organization's users in the Enterprise Admin Console before those users can start asking Claude for decks or designs.